Claude widgets are custom widgets that a user asks Claude to build for the Home Screen of an iPhone, iPad, or Android device. Anthropic offers them in beta on the Pro, Max, and Ultra plans. To get started, a user needs to update the Claude app. Anthropic announced the feature in the product update "Make your own phone widgets with Claude."